Someone deletes a Claude account, later decides to come back, and tries to register again. Instead of a new account, the sign-up may return an error about the email address. The exact wording of that Claude message is: "The email you used is either associated with an existing account or an account that was active within the last 30 days." A person who sees this text is in the situation of creating a new account after deletion, with repeated tries on one email address.